A pricing manager at a project-management software firm is preparing to revise the company's tiers and wants to see whether Claude can reach the catalog of plans, extras and prices kept in the billing system. The Chargebee plugin for Claude lists eight product lookup tools, its largest group, all under the `products_lookup-` prefix:

```
products_lookup-search_plans_tool
products_lookup-search_addons_tool
products_lookup-retrieve_plan_tool
products_lookup-retrieve_addon_tool
products_lookup-retrieve_item_tool
products_lookup-retrieve_item_price_tool
products_lookup-list_item_prices_tool
products_lookup-list_items_tool
```

The names cover four kinds of record: plans, addons, items and item prices. Two tools are named for searching (plans and addons), four for retrieving (a plan, an addon, an item and an item price) and two for listing (item prices and items). Her review of tiers and extras lines up with the plan and addon tools.